**My app needs to handle PDFs and pictures, and someone mentioned caching prompts too. Where would I find that in the Claude with Amazon Bedrock course?**

All of those topics are in the "Features of Claude" section of that Claude Academy course. It has six lessons: extended thinking, image support, PDF support, citations, prompt caching and the rules of prompt caching. For your app, the image support and PDF support lessons are the direct match. Caching gets two lessons, one on prompt caching itself and a second on its rules.

The section comes after "Retrieval Augmented Generation" and before "Model Context Protocol", and it ends with a quiz on features of Claude.